**Why does the admin login take two commands?**

*A colleague's notes for Anthropic's Admin API have these lines back to back. The URL appears twice. Typo?*

```bash
ant auth login --profile admin --scope "org:admin" --base-url https://api.anthropic.com
ant profile set base_url https://api.anthropic.com --profile admin
```

Both lines are intended. The first logs in with the `org:admin` scope under a dedicated `ant` CLI profile named `admin`, which keeps your routine commands from running with elevated access. The second covers the case where a profile called `admin` already exists: an existing profile keeps the base URL of its first login, so the URL is set on the profile explicitly afterward. Before exporting the token, also unset `ANTHROPIC_BASE_URL`, or a proxy or gateway named there will receive it.